Olga is setting up a shared request collection for her agency's developers. She has the URL for looking up one Slack attachment and now needs to fill in the header fields so that teammates don't have to guess.

The request is Get Bundle Target, a beta Claude Tag endpoint of the Claude API that retrieves one Bundle Target, meaning one Bundle attached to one Slack channel or workspace. Its path is `GET /v1/organizations/claude_tag/bundles/{bundle_id}/targets/{target_id}`. It accepts two headers, both optional: `anthropic-version`, a string, and `anthropic-beta`, an array of AnthropicBeta values.

Anthropic's example request sends both, along with the API key as a Bearer token:

```
anthropic-version: 2026-10-21
anthropic-beta: experimental-claude-tag-2026-10-21
Authorization: Bearer $ANTHROPIC_API_KEY
```

Olga can save these as defaults in the collection.